The anthropics/anthropic-sdk-python repository's own review rules, kept in REVIEW.md, address undeclared keys twice. On the Important list is "Code that drops keys a model does not declare from tool input Claude wrote". On the list of things not to report is "Keys a parsed model does not declare, which stay on the parsed object". Discarding such keys is therefore a finding, and their presence on the parsed object is not.